# Keeping bulk out of a Claude agent's context

A Claude agent pays for the material in its context, so bulky files and tool results deserve a deliberate home. The Claude API offers different levers depending on where the bulk originates.

Some of it arrives as input. Images should be downscaled to what the task needs. Tables and PDFs can go through the Files API with code execution, a sandbox where the extraction or calculation happens. If a task has nothing to extract or compute, that sandbox only adds tokens.

Other bulk comes from a single self-contained step, such as searching many files to answer one question. A subagent, optionally running on a cheaper model, can perform that step so that the intermediates stay out of the main context. Delegation is a poor fit when the model making the decision needs those intermediates to judge well.

The third kind accumulates gradually, as large results pile up over a long loop. Context editing and compaction deal with this on the server side. Neither is worthwhile for a short loop, or when the content they would clear is still needed. Every edit also breaks the prompt cache from the edited point onward.

An application can instead prune its own conversation history at natural boundaries, such as the end of a subtask. A client-side prune breaks the cache in the same way, and it carries an extra hazard. On models that run the preserved-thinking check, editing earlier turns from the client invalidates the thinking that follows. The prune therefore has to be gated on whether the model runs that check.